**Q: I grade thousands of eval cases with Claude and nobody's waiting on the results. Is there a cheaper way than calling the API in a loop?**

Submit them through the Message Batches API, which takes many Messages requests together and processes them asynchronously. All usage there costs 50 percent less than at standard API prices. The reduction isn't limited to one side of the exchange: input tokens, output tokens, and any special tokens are all discounted by half. Long test prompts and long graded answers therefore both benefit.

What you give up is the immediate response. A batch might take up to 24 hours, although many complete sooner, so it fits large-scale evaluations like yours.